**In my error logging I want to separate "Claude's API rejected this" from "we never reached the API." Does the C# SDK make that distinction?**

It does, through two exception types. The Anthropic C# SDK throws `AnthropicApiException` when the Claude API sends back an error response, so the request arrived and the API answered with a failure. It throws `AnthropicIOException` when it can't connect to the API.

Both types extend `AnthropicException`, and so do the SDK's other exceptions. That gives you a simple layout for your handlers: one `catch` for `AnthropicApiException`, one for `AnthropicIOException`, and after them a `catch` for the base class `AnthropicException` to log anything else that the SDK throws.